# Troubleshooting: early surprises in the Claude Code extension for VS Code

## The browser never opened during sign-in

Signing in with an Anthropic account normally finishes in the browser. When no browser window appears, use the URL that the chat panel displays and sign in there. You receive an authorization code. Return to VS Code, paste the code, and click **Continue**.

## Claude changed a file without asking

This is the default behavior on v2.1.283 or later, where conversations start in auto mode. In auto mode, a request such as "fix the typos in this file" leads directly to the edit. Manual mode is the setting for people who want to approve every edit first, so switch to it before making the request.

## The chat panel doesn't look like the standard design

As of v2.1.339, first-time installs in desktop VS Code have a default design. If your panel differs from it, turn on the **New Look** setting.

## It's unclear which account is in use

Type `/` in the prompt box at the bottom of the chat panel and select **Status** to see the signed-in account. If it is the wrong one, **Switch account** in the same menu opens the sign-in screen so that you can use another. **Sign out** ends the Anthropic account login, and it also removes your saved MCP server logins and plugin secrets.

## Sign out is missing from the `/` menu

The entry isn't shown when the extension uses a third-party provider, meaning Amazon Bedrock, Google Cloud's Agent Platform, or Microsoft Foundry. In most such cases **Switch account** is absent too.